**Q: When the openshell-policy quickstart says a policy is "proved" inside its ceiling, is that just a test suite firing sample requests at the sandbox?**

No. In the `openshell-policy` quickstart from anthropics/claude-quickstarts, the `agentpolicy` tool runs the proofs, and the decision itself comes from OpenShell's own prover, `openshell-prover`. That prover is a solver which reasons over both policies: the one being checked and the ceiling, the signed file stating the most network access a kind of agent may hold. Because it reasons over the policies instead of sampling traffic, the proof covers every request the policy could allow, not only the requests a test author happened to think of.